The `dcf-model` skill, part of the model-builder agent plugin in Anthropic's financial-services GitHub repository, tells Claude to deliver its discounted cash flow (DCF) valuation as an Excel file named like this:

```
[Ticker]_DCF_Model_[Date].xlsx
```

The workbook has two sheets. The DCF sheet carries the complete model with Bear, Base and Bull cases and three sensitivity tables at the bottom. The WACC sheet holds the weighted average cost of capital calculation. Key features listed by the skill are a case selector (1/2/3), a consolidation column built with INDEX/OFFSET formulas, color-coded cells, cell comments on all inputs and professional borders.